To learn whether an authenticated HTTPS marketplace clone will work in Claude Code, unset `GIT_ASKPASS` in a terminal and try `git -c core.askPass= ls-remote <url>`. Success with no prompt means you can repeat the add or update. Claude Code disables git's prompts and askpass programs, so the token for the host has to be stored ahead of time. GitHub users arrange this by running `gh auth login` and `gh auth setup-git`, and users of other hosts save a personal access token. In both cases the token must be available through your git credential helper.